**True or false: web access in self-hosted Claude Managed Agents**

The `inference.provider` setting names the provider that answers a self-hosted server's model calls. Web tools must be turned on before either `web_search` or `web_fetch` is available, and each statement below assumes they are.

**1. On `vertex`, an agent can search the web and fetch pages.** False. `vertex` supports `web_search` but not `web_fetch`. An agent that lists `web_fetch` runs without it and no error appears. Async tools work on `vertex`, and fast mode is not available there.

**2. On `bedrock`, at least `web_search` works.** False. Neither web tool is supported, and agents run without both silently.

**3. With `gateway`, the answer depends on a second setting.** True. A `gateway` provider is your own model gateway, and its `format` setting decides. The `anthropic-messages` format supports both web tools. Any other format drops both, again with no error.

**4. If the agent's definition lists `web_search`, the agent can use it.** False. The definition keeps listing the tool even when the provider or format doesn't support it.

**5. An agent on `bedrock` has no route to the web.** False. Custom tools, MCP tools and the tools that your workers run are available with every provider, so a custom tool or an MCP server can supply web access.

**6. Any provider that supports both web tools also supports async tools.** False. A gateway in the `anthropic-messages` format has both web tools, yet with any gateway you leave out `async_tools` (`asyncTools` in Java and PHP, `AsyncTools` in C# and Go) when creating a session. On `bedrock`, async tools work, but you leave the field out in AWS GovCloud.